# Briefing: Three Nonprofits on Using Claude for Analysis

Anthropic's Claude for Nonprofits page carries testimonials from nonprofits, and three of them describe analytical work. The results below are the organizations' own claims.

**Policy analysis.** One nonprofit had analyzed more than 750 state anti-trafficking policies. Its government affairs team consists of one person. With Claude's help, the organization said, that team turned the analysis into recommendations that local advocates can take to their legislators, with the aim of closing gaps that leave people vulnerable. It described Claude as "a research fellow who never gets tired."

**Cost analysis.** A second nonprofit used Claude to show one of its partner agencies what the agency was paying at retail compared with buying through the nonprofit. According to the testimonial, that agency "now spends 40% less to feed the same neighbors." The figure refers to that single agency. The organization also said that Claude helps it find savings that it would never have spotted on its own.

**Needs analysis.** A third nonprofit said that Claude gives it "in half an hour what once took an analyst ten days." Its example was finding, within its data, where women are having to cross borders to access care. The organization said that such insights reveal unmet need and help it bring care closer to the women who need it most.

The three accounts end in different outputs: recommendations for advocates, lower spending for a partner, and a view of where care is missing.